**Postmortem exercise: two ticket notes that should not exist**

This hypothetical incident involves a support agent on Claude Managed Agents (beta) with a custom tool named `add_ticket_note`. Custom tools are executed on the application's side.

**What happened.** The team set the tool's `permission_policy` to `{"type": "auto"}`, which lets the server allow a call, deny it, or ask. Two unwanted notes appeared on tickets that week.

**Evidence.** The session transcripts still existed. Managed Agents sessions are stateful resources, and their transcripts persist until you delete them. Managed Agents is not eligible for zero data retention (ZDR), apart from self-hosted Managed Agents under Legacy ZDR.

**First note.** The call carried an `evaluated_permission` of `deny`. Such a call must be skipped with nothing executed, and the agent gets a tool result telling it the call was denied. The team's environment worker came from an older SDK, and older workers can run denied calls.

**Second note.** An operator had interrupted the session over the session event stream, which is how an application sends events, streams responses, and interrupts or redirects a running session. The call closed, yet a hand-written handler executed it afterward. Calls that close before they run must be skipped.

**Fixes.**

1. Upgrade the worker. Environment workers in Python SDK 2.16.0, TypeScript SDK 1.16.0, Go SDK 2.17.0 and later act on each call's outcome.
2. Rewrite the handler to run `allow` calls and send their results, run `ask` calls only after approving them, and skip both `deny` calls and closed calls.
3. Keep the application code that confirms `ask` calls, since upgraded workers leave that step to the application.